Shutting down a self-hosted Claude Managed Agents server in the middle of a risk detection check makes that check fail. Setup can stop a check as well, and the console says so in a tooltip, while the actual reason is written to the server log. The tooltip belongs to the **Failed** label on the risk detection page. To try again after a failure, click **Run check** or wait for the next check.